Copying the connection string unchanged from the server values file isn't enough for a Kubernetes backup test of self-hosted Claude Managed Agents. The load belongs in the second database, so the database name becomes `<database>_restored`. Any certificate path needs to refer to a copy of the certificate on the machine running the load. A password, if the string has one, is removed because you'll be prompted for it. The edited string is what `pg_restore` receives after its `-d` flag.